No "pending" marker stands in for a risk read that never took place: in a household drift analysis the read is simply left out, and if the analytics pass did not run at all, the whole risk part goes with it. Numbers that do appear are quoted from the analytics platform without recomputation, each alongside the reference given in the Data Note. These conditions govern Risk & Scenario Analysis in the drift-analysis template that the portfolio-rebalance-review skill uses in Claude for Financial Advisors, from Anthropic.